Seven model IDs outside the Opus, Sonnet and Haiku families can power an agent configured visually on Claude Platform. Six of them come in matching pairs: `claude-fable-5` and `claude-mythos-5`, `claude-fable-5-1` and `claude-mythos-5-1`, `claude-fable-5-2` and `claude-mythos-5-2`. The seventh is `claude-mythos-preview`. These are the Fable and Mythos entries supported by the Claude Console agent builder for Claude Managed Agents, in beta on each of them.